Every log at a concert-ticketing company flows through AWS tooling. So when a ticket asks for records of Anthropic staff viewing content from its Claude Platform on AWS assistant, the engineer starts drafting an AWS CloudTrail filter.

The filter would match nothing of that kind. Claude Platform on AWS is covered by Access Transparency, but its events, such as `anthropic_access` for a human view, are generated within Anthropic's Compliance API and not in CloudTrail.

To read them, the engineer signs in to the Claude Console from the AWS Console with the Admin role, turns on the **Compliance API** toggle on the Compliance page, and then reads the Activity Feed. The IAM policy must allow `UpdateComplianceSettings` for the toggle and `ListComplianceActivities` for the feed; `AnthropicFullAccess` includes both. Anthropic records events even while the Compliance API is off, but they are readable only while it is on.